Fixing bugs, drafting reports, and filling in forms are tasks that come up in high volume during everyday coding and professional work. Of the two 5.6 models that Anthropic announced together in its changelog, the one it describes as built for this routine, high-volume workload is Claude Sonnet 5.6. Its companion release was Claude Opus 5.6.